Allow as long as 30 seconds for the check that runs after submitting a customer-managed encryption key (CMEK), such as a Google Cloud KMS key, on Claude Enterprise. Protection covers data written from the point the key is added. An unsuccessful attempt ends with **The encryption key couldn't be added.** Success is reported as **Encryption key configured.**